`Hook JSON output had unrecognized keys` is the message to search for in the Claude Code debug log to see which fields of a hook's JSON were ignored. It helps when a field such as `permissionDecision` or `additionalContext` was returned at the top level instead of inside `hookSpecificOutput`, a mistake that Claude Code doesn't report as an error. The log comes from starting Claude Code with the debug flag:

```bash
claude --debug
```